Starting a presentation from nothing is one of the basic jobs that Claude can take on inside PowerPoint. The person supplies a prompt describing the presentation they need, and a new slide deck is created from it. This prompt-to-deck ability belongs to Claude for PowerPoint, Anthropic's tool for building and editing presentations without leaving the app, which is also labeled Claude in PowerPoint.